Dana, who runs IT for an insurance broker, built a permission set that leaves out web search and attached it to the trainees' group. The next morning, a trainee is still searching the web in his conversations with Claude. She checks the permissions twice and finds nothing wrong.

The likely cause is the trainee's member role. In a Claude Enterprise organization, custom roles only affect members whose role is set to "Custom." Members with the User, Admin, or Owner role get their permissions directly from that role, and custom roles don't apply to them. If the trainee is still a User, the restriction never reaches him. Dana's fix is to change his role to "Custom," after which the custom roles assigned to his groups determine his access.